**External Storage in the Claude API: what it is and the states it can be in**

External Storage is a storage bucket that lives in an organization's own cloud account. Anthropic writes inference data to that bucket from each Workspace that the storage is attached to. In the Claude API, the bucket is represented by a `BetaExternalStorage` object whose `type` is `"external_storage"`.

An organization registers a bucket by calling Create External Storage, `POST /v1/organizations/external_storage`. The endpoint is in beta, so a request must send `efs-2026-10-01` in the `anthropic-beta` header. The `anthropic-version` header is optional.

Registration and verification are separate steps. The create call saves the storage as `pending_configuration`, and the bucket is verified when the storage is activated. A successful create response therefore shows that the bucket was recorded, not that it was verified.

The object's `status` field is itself an object, and its `type` holds one of four values:

- `pending_configuration` means that the storage isn't verified yet.
- `available` means that the storage is verified, no Workspace has it attached, and Anthropic doesn't use the bucket.
- `active` means that at least one Workspace has the storage attached.
- `draining` means that no Workspace has the storage attached. A Workspace can attach it again, unless the status's `removal_started` field is true.

Both `available` and `draining` describe storage with no Workspace attached, but they are distinct values, and only `draining` carries `removal_started`. Code that asks whether any Workspace is attached to the bucket should test for `active`, and code that asks whether verification is still outstanding should test for `pending_configuration`.